Making a Claude Managed Agent check with a person before it runs commands or posts anywhere depends on having an interface where the confirmations show up. Given that interface, the gate is a permission policy set on `bash` for commands, or on whichever `mcp_toolset` is involved, although MCP tools default to asking already. Anthropic's launch-your-agent skill lists this as a hardening step to apply after v0, and the policy it names is `always_ask`.